# Six mistaken beliefs about Claude structured outputs, corrected

Structured outputs make Claude follow a schema, through JSON outputs (`output_config.format`) or strict tool use (`strict: true`).

**"Every Claude product has them."** The Messages API offers structured outputs on every model. Claude Managed Agents does not have them.

**"They only suit one blocking request at a time."** Batch processing runs them at scale with a 50 percent discount, and streaming returns the output in pieces.

**"Streaming means every value builds up gradually."** In a streamed JSON output, a list of strings or numbers can arrive complete. So can a string that has `enum`, `const`, `format`, or `pattern`.

**"HIPAA eligibility covers anything in the request."** Structured outputs are HIPAA eligible, but protected health information (PHI) must never appear in the schema's property names, `enum` values, `const` values, or `pattern` regular expressions. PHI belongs only in prompts and responses, where HIPAA safeguards protect it.

**"The Python SDK accepts a schema dictionary under `output_format`."** Starting with v1.0 of the Anthropic Python SDK, `output_format={...}` with a dictionary raises a `TypeError`. A raw schema goes in `output_config`.

**"Then every `output_format` argument in Python has to be rewritten."** A Pydantic model is the exception. Passing `output_format=Model` to `parse()` or `stream()` keeps working unchanged and requires no beta header, because the SDK sends the model to the API as `output_config`.